**Decision guide: stop, score or hold in `rfq-to-quote`**

The `rfq-to-quote` skill in the Claude for Manufacturing plugin moves an RFQ (request for quote) toward a quote. Its early steps follow these rules.

**The stated facts show the plant cannot make the part.** This is a hard disqualifier. Step 3 stops the sequence with a no-bid recommendation and the specific reason, before any question is put to the customer. Only the sequence stops: the inquiry remains open, and the estimator may override and proceed.

**A possible violation depends on a missing field.** It does not qualify as a stop. It becomes a scoring input for step 5.

**Questions are still unanswered at step 5.** The skill scores anyway. It returns a provisional bid/no-bid with its reasoning and the unanswered questions that would change it. Most RFQs arrive with at least one gap, so blocking would stall the chain on nearly all of them.

**Different lines deserve different answers.** The RFQ is marked `partial`, since the recommendation is given per line as well as overall. The estimator confirms or declines at Gate 2, the bid/no-bid approval point.

**The user asked to "take this all the way to a quote."** The skill still tells Claude to draft no customer-facing price, lead time or terms in the same pass as the questions they depend on. Its reasoning is that a quote built on an open question prices a guess, and once it exists it gets sent. Quoting with those questions as exclusions is possible, but only as the estimator's call at Gate 2 after seeing them, never as a default.

**The customer replies.** Answers go back in at step 2, extraction into the intake form, and step 5 re-scores on a smaller gaps register.

**The customer stays silent.** The inquiry becomes stale, counted from `questions_sent_at`, and is neither cancelled nor declined.